Finding out which service accounts a given workspace contains takes a `GET` to `/v1/organizations/workspaces/{workspace_id}/service_accounts`, which the Anthropic Rust SDK returns as `Page<BetaServiceAccountWorkspaceMember>`. The method is `list`, called with `ServiceAccountListParams`. A `POST` to that path adds a service account to the workspace and produces one `BetaServiceAccountWorkspaceMember`; that method is `add`, called with `ServiceAccountAddParams`. Both are beta and are reached through `client.beta().organization().workspaces().service_accounts()`.

```rust
// list_params: ServiceAccountListParams -> Page<BetaServiceAccountWorkspaceMember>
client.beta().organization().workspaces().service_accounts().list(list_params).await
```